Two outcomes are possible for a Claude feature that Anthropic offers before general availability: it may earn a permanent place in Claude, or it may not, and a feature that fails to work out is sometimes removed. Keep this in mind before you come to depend on anything marked as research preview or as beta, since neither label promises that the feature will stay.